**`CLAUDE_CODE_SUBPROCESS_ENV_SCRUB` in Claude Code**

`CLAUDE_CODE_SUBPROCESS_ENV_SCRUB` is an environment variable that Claude Code 2.1.83 added on March 25, 2026. Set to `1`, it stripped Anthropic credentials and cloud provider credentials from the environments of subprocesses. Three kinds of subprocess were named in the release: the Bash tool, hooks, and MCP (Model Context Protocol) stdio servers.

```
CLAUDE_CODE_SUBPROCESS_ENV_SCRUB=1
```